A marathon results service asks Claude to merge timing data into one file by running code, then sends a second request for age-group rankings. To avoid losing the merged file, the Go developer has Claude rebuild it from scratch each time.

Passing the container id back keeps files across requests. This service uses no Agent Skills, so the right choice in the Anthropic Go SDK is the `OfString` variant of the `Container` union, which is non-beta and works on `client.Messages.New`. The same variant serves a `pause_turn` continuation, where the id is sent back to continue the turn. Here `next` is the follow-up `anthropic.MessageNewParams`:

```go
if response.Container.ID != "" {
    next.Container = anthropic.MessageCreateParamsContainerUnion{
        OfString: anthropic.String(response.Container.ID),
    }
}
```

The condition matters: `OfString` is for requests without skills. If the service later loads a skill such as `pptx`, the id moves to `OfContainers.ID`, beside the `Skills` list.